A knitting-pattern marketplace is adding very long pattern books to several services. The developer wants the Anthropic SDK to finish cut-off Claude responses on its own, and needs to know which call path to use and whether a header must be added by hand.

Automatic resuming belongs to Resumable Messages, a beta feature that continues a paused turn with a resumption token. Once the auto-resume helper is passed at client creation, it applies to requests sent through the beta messages interface. That interface is `client.beta.messages` in Python and TypeScript, `client.Beta.Messages` in C# and Go, `client.beta().messages()` in Java and Rust, and `$client->beta->messages` in PHP.

For those requests the SDK enables Resumable Messages and sends the `resumption-2026-10-08` beta header itself, so the call needs neither setting. The output of all the requests comes back as one response, which can still be unfinished and should be checked.